**Surely thinking settings are just request options, separate from the prompt text? I want a UI toggle that switches thinking modes mid-chat without losing my Claude cache.**

That toggle will cost you the cached conversation. On the Claude API, the thinking configuration is rendered into the prompt, so changing it affects prompt caching. Switching thinking modes invalidates cached message prefixes, and so does changing the budget in extended mode. Either change can also invalidate cached system prompts and tools, so the loss may reach beyond the messages. Swapping the toggle for an effort control isn't a safe workaround, because changing the `output_config.effort` value can do the same. To keep reading from the cache, hold the thinking parameters and the effort value steady across the requests that share a prefix.